The name of a Claude deployment in Microsoft Foundry is set once, while you configure the deployment, and it cannot be changed after creation. It is also the value that API requests pass as `model`. Names let one Claude model exist several times: you can create multiple deployments of the same model, each named differently, to manage separate configurations or separate rate limits.